**Getting 404 on Delete Code Artifact in the Claude Compliance API. Causes?**

`DELETE /v1/compliance/apps/code/artifacts/{artifact_id}` returns 404 when the Code Artifact doesn't exist, and also when it exists but belongs to another parent organization. Check the `artifact_id` for typos (it is a tagged ID like `cart_abc123`), then check that the Artifact is under your own parent organization. An Artifact that was already deleted gives 404 as well.

One exception applies: when the server cannot delete in every organization that your key reaches, the endpoint returns 403 with error code `deletion_not_allowed` in place of the 404.